The known-limitations reference in the Zoom plugin, a partner-built Claude plugin in Anthropic's knowledge-work-plugins repository, describes a minimum duration for Zoom recordings. It states that recordings shorter than 3-5 seconds will not be saved. The limit covers two cases: cloud recordings and local recordings made via the SDK. For developers who need to capture very short sessions, its advice is to make sure the recording runs for at least 5 seconds.